**Two kinds of waiting in a Claude API application**

A user of an application built on the Claude API can be left waiting in two different situations, and Claude Platform has a separate technique for each.

The first wait comes before an answer. Thinking is the reasoning that Claude does on its way to a reply, and an application does not have to leave the screen empty while it happens. By streaming thinking summaries, the application shows a summary of Claude's thinking piece by piece as it arrives, and it shows the answer after that. The order is summary first, answer second.

The second wait belongs to agents, which are applications in which Claude calls tools over a series of steps. With thinking, such an agent can reason in the gaps between one tool call and the next. Anthropic's small inventory agent is an example of this pattern. An agent may also go through several tool-calling steps without saying anything, and the person watching then has no report of progress.

For this second case the application does some bookkeeping. It keeps a count of the tool-calling steps in which the agent was silent, and it uses that count to decide that a reminder is due. The reminder is a turn-scoped system message, meaning a system message whose scope is a turn, and its content asks Claude for an update.

| Situation | What the application does |
|---|---|
| Claude is thinking before it answers | Streams the thinking summary, then displays the answer |
| An agent calls tools step after step in silence | Counts the silent steps and sends a turn-scoped system message that requests an update |